**My agent just finished a change and I'd love a second pair of eyes on it before I move on. Can I ask Verity by Codacy for that whenever I want?**

Yes. The Verity by Codacy plugin in the Claude marketplace includes a component named `analyze`, which runs an independent AI review of the current change on demand. Its description calls the result a second opinion and lists three things that it covers: quality, security, and whether the code matches its stated intent. That third check compares the code with what it was said to be for. The component is meant for cases where the user asks for a review or a check.